**Q: We were planning to call our Claude Code marketplace `claudeai-team-tools` so that people know it's for Claude. Any problem with that?**

Yes, the prefix is reserved. Names that start with `claudeai-` belong to marketplaces hosted on claude.ai, and `claude plugin marketplace add` refuses any other marketplace that uses one. The error reads:

```
Cannot add marketplace "<name>": names starting with "claudeai-" are reserved for marketplaces hosted on claude.ai
```

Here `<name>` is the marketplace's name, so yours would show `claudeai-team-tools`. Unless your marketplace is hosted on claude.ai, drop the prefix from the `name` field in `marketplace.json` before your teammates try to add it.